A warehouse tool asks Claude for the pixel positions of barcodes in large shelf photos, and the points land off target. A second feature, a browser agent, fails outright on big screenshots.

Both symptoms trace to oversized images. When a picture exceeds the model's long-edge or visual-token limit (2,576 px and 4,784 tokens on Claude 4.7 and later models, 1,568 px and 1,568 tokens on all others), the Claude API by default shrinks it to the largest size that fits, keeping the aspect ratio and capping token cost. Setting the image block's `transformations` field turns that downscale into an error, so the developer learns which shelf photos are too large.

Screenshots and zoom images returned to the computer use and browser use toolsets are the exception. An oversized `tool_result` image gets a validation error and is not downscaled, so the application has to resize it first.